When a machine in a 3D-print farm goes down for maintenance, the shop's assistant on Claude Fable 5.1 should stop sending jobs to it. The developer's Python filters the tool out:

```python
tools = [t for t in tools if t["name"] != "print_on_bay_2"]
```

Deleting a definition edits the history that earlier `thinking` blocks were signed against, so the Claude API's preserved-thinking check reports `tool_set_changed`. The way to withdraw a tool mid-conversation is a `tool_removal` block. The steps are:

1. Leave `print_on_bay_2` in the `tools` array exactly as first sent.
2. Append a `tool_removal` block for it.
3. If the model calls the tool anyway, return an ordinary "not available" error as the result.

`tool_removal` depends on mid-conversation `role: "system"` messages, so a model that doesn't accept those, such as Claude Sonnet 5, doesn't accept it either.